Seven platforms can hold Claude's tool arguments to a developer's JSON Schema. They are Microsoft Foundry, Claude Models on Google Cloud (Google managed), Claude Models on Google Cloud (Anthropic managed), Claude Platform on AWS, Amazon Bedrock (bedrock-runtime), Amazon Bedrock, and the Claude API. On each of them the capability has stable status. It is called strict tool use and is enabled by `strict: true` on a tool definition.